With `CodeExecutionTool20260521Param`, the Anthropic Go SDK offers code execution outside beta, on `client.Messages.New`. The tool returns a `BashCodeExecutionToolResultBlock`. For a block named `b`, the field `b.Content` is a union, so `b.Content.Type` must be checked first. Files that Claude wrote appear in `b.Content.Content`, with one `FileID` per entry.

```go
if b, ok := block.AsAny().(anthropic.BashCodeExecutionToolResultBlock); ok {
    if b.Content.Type == "bash_code_execution_result" {
        for _, output := range b.Content.Content {
            fileIDs = append(fileIDs, output.FileID)
        }
    } else {
        fmt.Println("error:", b.Content.ErrorCode)
    }
}
```